**Q: So if I run use-case-triage in the privacy-legal plugin, it writes my privacy impact assessment for me, right?**

No. In the privacy-legal plugin of Anthropic's anthropics/claude-for-legal repository, use-case-triage sits upstream of PIA (privacy impact assessment) generation and is faster than it. Triage does not write the assessment. It decides whether one is needed and on what terms, answering the question that comes up before anyone runs a PIA: "does this thing even need one?" The deep work belongs to the separate PIA generation skill. The two are linked, though: when triage finds that an assessment is required, its last step is to offer to continue into PIA generation.